Long responses that end in the middle of a sentence or a tool call can be continued on Amazon Bedrock, provided the workload runs outside AWS GovCloud and uses one of ten models on the Messages API:

| Family | Models |
| --- | --- |
| Fable | Claude Fable 5.1, Claude Fable 5 |
| Mythos | Claude Mythos 5.1, Claude Mythos 5 |
| Opus | Claude Opus 5.5, Claude Opus 5, Claude Opus 4.8 |
| Sonnet | Claude Sonnet 5.5, Claude Sonnet 5 |
| Haiku | Claude Haiku 5.5 |

The beta that does this is called Resumable Messages.